# How to pass your own documents to Claude on Microsoft Foundry

A `search_result` block hands Claude a piece of your text labeled with a source and a title, so that an answer can be attributed to it. These steps cover Microsoft Foundry.

1. **Use the Messages API.** It is the only API listed for search results on Microsoft Foundry, and it supports them for all models. The same holds on Amazon Bedrock, Amazon Bedrock (bedrock-runtime) and Claude Models on Google Cloud (Google managed).

2. **Choose a model.** Search results work on every model, so the feature does not narrow the choice.

3. **Decide where the blocks go.** The Messages API gives you two positions. Content you have already fetched can sit directly in a user message. Content that a custom tool retrieves during the conversation goes inside a tool result. Assistant messages that contain search results are rejected.

4. **Build the content.** This user message content pairs one result with a question:

```json
[
  {
    "type": "search_result",
    "source": "https://example.com/setup",
    "title": "Setup guide",
    "content": [{ "type": "text", "text": "Restart the device after installing." }],
    "citations": { "enabled": true }
  },
  { "type": "text", "text": "What do I do after installing?" }
]
```

5. **Respect the mixing rule.** A user message may combine search results with other block types. In a `tool_result` content array, one `search_result` means every block must be a `search_result`; otherwise the request returns a validation error.

6. **Turn citations on consistently.** They are disabled by default, and a request that mixes enabled and disabled results fails with an error.